**Format of an `inferenceModels` entry in Claude Desktop on 3P**

An entry in `inferenceModels`, the model picker's list in Claude Desktop on third-party (3P), is either a model ID string or an object. Within an object, `name` holds the model ID and all other fields are optional. The optional fields that affect how the picker shows the model are `labelOverride`, `supports1m`, `prefer1m`, `behavesAs`, and `supportsFastMode`. Both forms appear in this Amazon Bedrock example:

```json
{
  "inferenceModels": [
    "us.anthropic.claude-sonnet-5",
    { "name": "us.anthropic.claude-opus-5" }
  ]
}
```